# Worked example: adding context to each prompt with a hook (Claude Agent SDK, Python)

A team wants its agent to learn the current sprint name whenever a user sends a message. A hook, which is a function that the SDK calls on a lifecycle event, does this. The fitting event is `UserPromptSubmit`: it fires when a user message is about to go to the model, and its common uses are injecting context and audit logging.

```python
from claude_agent_sdk import ClaudeSDKClient, ClaudeAgentOptions, HookMatcher
from claude_agent_sdk.types import HookContext, HookInput, HookJSONOutput

async def add_sprint(
    input_data: HookInput, tool_use_id: str | None, context: HookContext
) -> HookJSONOutput:
    return {
        "hookSpecificOutput": {
            "hookEventName": "UserPromptSubmit",
            "additionalContext": "The current sprint is named Heron.",
        }
    }

matcher = HookMatcher(matcher=None, hooks=[add_sprint])

options = ClaudeAgentOptions(
    model="claude-sonnet-4-6",
    hooks={"UserPromptSubmit": [matcher]},
)

async with ClaudeSDKClient(options=options) as client:
    await client.query("Which sprint are we in?")
    async for message in client.receive_response():
        ...
```

The hook is async and accepts three parameters: `input_data`, `tool_use_id` (a string or `None`) and `context`. Its three types come from `claude_agent_sdk.types`, whereas `HookMatcher` comes from the top-level `claude_agent_sdk` package.

Inside the returned `hookSpecificOutput`, `hookEventName` names the event, and the `additionalContext` string is injected into the model's context.

Registration has two layers. `HookMatcher(matcher=None, hooks=[...])` wraps the function, and the `hooks` option maps the event name to a list of such matchers.

The final block runs the agent. `client.query()` sends the prompt, and the loop over `client.receive_response()` is where `AssistantMessage`, `UserMessage` and `ResultMessage` objects are handled.

If the team later wants per-turn metrics or cleanup, the event for that is `Stop`, which fires when the agent turn completes.